Two calls to the same UI-enabled MCP tool leave two iframes in the conversation, because the first persists in the transcript and the second is mounted alongside it. Widgets have no explicit "submit and close" action, so an instance lives on after use, yet a later call never picks it up again. This is how MCP app widgets built with `@modelcontextprotocol/ext-apps` behave, as described in `apps-sdk-messages.md`, a reference file of the `build-mcp-app` skill in Anthropic's `mcp-server-dev` plugin.